**Supplying a large custom system prompt in Python**

When a custom system prompt for a Python Claude Agent SDK agent grows large, store it in a file and give the SDK the path. An inline string that is longer than the operating system allows for an argument stops the CLI subprocess from starting. The file-based alternative is a dictionary with `"type"` set to `"file"` and a `"path"` value, known as the `SystemPromptFile` form:

```python
system_prompt={"type": "file", "path": "instructions.md"}
```